**If Claude calls the same skill several times in a Claude Code session, am I filling context with duplicate copies?**

That depends on whether the rendered content, meaning the skill text after substitutions, has changed. When Claude re-invokes a skill and the rendered content is identical to the copy already in context, Claude Code inserts only a short note saying the skill is already loaded. No second copy is added.

When the rendered content differs, Claude Code appends the full content again. Two things cause such a difference: the arguments passed to the skill changed, or a dynamic context command in the skill produced new output. A skill with `$ARGUMENTS` in its body, invoked with different arguments each time, therefore adds its full text on each of those invocations.